**Q: Our provisioning script enables a Claude API federation rule on a bunch of workspaces, and sometimes it gets rerun after a partial failure. Do I need to check first whether the rule is already on for each workspace, so I don't end up with duplicates?**

No pre-check is needed for that purpose. The Claude API's beta Add Federation Rule Workspace endpoint (`POST /v1/organizations/federation_rules/{federation_rule_id}/workspaces`) is idempotent, meaning that repeating the same call leaves things as the first call did. When the rule is already enabled for the workspace named in `workspace_id`, the endpoint returns the existing enablement. Your script can simply send the request again for every workspace on a rerun. Each call still needs an OAuth access token with the `org:admin` scope, and a rule that was archived in the meantime is rejected with HTTP 400.